`Anthropic::UserMessageParam.new` builds a user message directly in v2 of the Claude API Ruby SDK (API version `2026-10-21`), and it needs no `role:`. It is one of three ways to write a message. `Anthropic::MessageParam.new` with a `role:` returns an instance of the class for that role, and plain hashes work exactly as they did before.

```ruby
Anthropic::UserMessageParam.new(content: "Hello, Claude")
Anthropic::MessageParam.new(role: :user, content: "Hello, Claude")
```